Lin builds a travel assistant in which one agent hands work to a second agent, which calls a Model Context Protocol (MCP) tool, which reaches a booking system. Her stopgap is to pass the user's token down the whole chain, and she is unsure what the user actually agreed to.

Delegated and agentic access is the in-scope topic of the MCP Authorization Interest Group that matches her case. It covers use cases for on-behalf-of token exchange, downstream resource access, audience restriction, and consent when an MCP client acts through chains of agents or tools. Lin can write up her chain as a use case in a thread in the `#auth-ig` Discord channel. The Agents IG is a related group, since delegated access and consent for multi-agent chains overlap heavily with agentic use cases.